Anthropic's guide "How to prepare for AI-driven code modernization projects" defines a certificate as the conditions every modernization change must meet, and it lists parity conditions that a certificate can include. The current and target versions produce the same output from the same input, and that input can be live, recorded, or Claude-generated. Persisted state and wire formats round-trip between the current and target versions. Changes also run in staging for an agreed period with no regressions in error rates, latency, or alerts.